**What `succeeded` does and doesn't show in batch results**

`succeeded` is the result type given in Claude API batch results to a response that stopped with `schema_enforcement_failed`, the stop reason by which models later than Claude 5.5 can report structured output that missed its schema. The result type alone therefore can't confirm a match. Check each response's `stop_reason` too, and parse JSON output only when it is `end_turn`.